**Refusing an upload before it is stored**

To keep an uploaded file from being stored by Anthropic, and to keep that copy from being passed to Claude, a Claude Enterprise organization's AI security server responds HTTP 200 with `{"action": "deny"}`. Responding `{"action": "allow"}` lets it through. The refusal has a gap: when the app reads text on its own and sends it along with the message, that text might still go through. The server, an HTTPS service Anthropic calls under Inference hooks, receives this kind of request as a file frame when file checks are on, and no special verdict format is needed for it.